Looking at files inside the sandbox alters nothing, so approval is unnecessary for `read`, `glob` and `grep` on Claude Managed Agents (beta). Running commands and modifying files is different: `bash`, `write` and `edit` should be evaluated by the server under `auto`. Any of the three whose effects outside the sandbox you could not reverse needs `always_ask`, and `bash` needs it whenever end-user text is relayed to the agent. You must set these yourself, since the agent toolset's default policy, `always_allow`, skips approval on every call.